**Ramp Data in the Claude Marketplace**

Ramp Data is a plugin listed in the Claude marketplace on claude.com. Its listing summarizes its purpose in one line: "Search and analyze Ramp spend across 50,000+ businesses." Claude users reach the data through the Ramp Data MCP, the listing's name for the integration that exposes Ramp Data as a set of tools. The data, the listing says, comes from billions of dollars in real corporate spend.

Two named parts are included in Ramp Data. The first, Ramp Rate, covers vendor adoption, pricing, and switching trends. The second, the AI Index, covers how businesses are spending on AI. Ramp Rate is therefore concerned with vendors, while the AI Index is concerned with a single area of spending.

The tools follow the same division. Nine are provided in total, and each name begins with a prefix that identifies the part it belongs to. Six tools start with `ramp_rate_` and belong to Ramp Rate, and the remaining three start with `ai_index_` and belong to the AI Index.

On the question of audience, the listing names five groups that use Ramp Data: founders, procurement leads, researchers, investors, and policy analysts. It also states that Ramp Data is cited by leading publications like NYT, WSJ, Bloomberg, and more. These statements about users and press citations are the listing's own description of the product.